An operations coordinator at a freight brokerage is writing a rollout checklist. The reps keep deal records in Salesforce and discuss them in Slack, so she has penciled in two separate tasks, one to hook each service up to Claude.

With Salesforce in Claude, those two tasks are not needed as separate items. This plugin, built by Salesforce, already bundles the Salesforce connector and the Slack connector, so it works without connecting each service separately. Her checklist should still keep the organization's setup: a Claude Primary Owner or Owner configures the Salesforce MCP connector under Organization settings > Connectors, and each member signs in with their own Salesforce account on first use. The plugin is in beta on all paid Claude plans for organizations that Salesforce approves through its beta sign-up.